**Marking fields by sensitivity tier for Zoom co-browsing**

To sort form inputs into always-hidden and consent-based groups, one example uses a class and a `data-privacy` attribute. Always-hidden inputs (Tier 1) match `".pii-mask, [data-privacy='full']"`, and consent-based inputs (Tier 2) match `"[data-privacy='optional']"`. The settings object in that example hands the Zoom Cobrowse SDK the Tier 1 string alone; the Tier 2 string is declared as `tier2Fields` but not passed in.

```javascript
piiMask: {
  maskType: "custom_input",
  maskCssSelectors: tier1Fields,
}
```

This is the progressive privacy masking example in the Form Completion Assistant use case of the partner-built Zoom plugin, found in Anthropic's knowledge-work-plugins GitHub repository.